**We don't use any of the apps that come preset with the productivity plugin. Does that mean we're stuck unless we switch tools?**

No, you don't need to switch. The productivity plugin in anthropics/knowledge-work-plugins ships with an `.mcp.json` file that pre-configures specific MCP servers, but those presets are not the only ones allowed. Any MCP server in the same category works. The plugin's workflows ask for a category, such as chat or project tracker, so what matters is that your tool belongs to that category and has an MCP server. A team tracking work in Shortcut, for instance, would fill the project tracker category with that tool even though it isn't among the pre-configured servers.